**Approved or Not approved: the end of a live app's change review**

**Approved** and **Not approved** are the two ways Anthropic's review of a change to a live Linked billing app ends (Claude Platform OAuth, beta). Approval makes the app live again, so any eligible customer can link, the **Test users** list is hidden, and the testing cap rules, such as the required cap of $50 USD or less, stop. Otherwise the status becomes **Not approved**, linking stays limited to test users, and those cap rules continue.